**Migration note: dropping the interleaved thinking beta header on Claude Sonnet 4.6**

Some Python code for the Claude API still combines manual extended thinking (a `budget_tokens` target, the legacy mechanism) with a beta header so that Claude thinks between tool calls. The pattern looks like this, where `tools` and `messages` are lists defined earlier:

```python
response = client.beta.messages.create(
    model="claude-sonnet-4-6",
    max_tokens=16000,
    thinking={"type": "enabled", "budget_tokens": 10000},
    tools=tools,
    messages=messages,
    betas=["interleaved-thinking-2025-05-14"],
)
```

The call works, but the header is deprecated on Claude Sonnet 4.6. That model also supports adaptive thinking, which interleaves automatically. The replacement needs no `betas` argument:

```python
response = client.messages.create(
    model="claude-sonnet-4-6",
    max_tokens=16000,
    thinking={"type": "adaptive"},
    tools=tools,
    messages=messages,
)
```

Response handling stays the same. Loop over `response.content` and branch on `block.type`: read `block.thinking` for `thinking`, `block.name` and `block.input` for `tool_use`, and `block.text` for `text`.

Whether other services can make the same change depends on their model:

- **Claude Opus 4.6** accepts both thinking modes, but only adaptive thinking interleaves there. A manual budget gives no thinking between tool calls.
- **Claude Haiku 4.5, Claude Opus 4.5 and Claude Sonnet 4.5** offer manual extended thinking only, so they keep the `interleaved-thinking-2025-05-14` header. Claude Opus 4.5 is deprecated on Anthropic-operated platforms, and Claude Sonnet 4.5 is retired except on Amazon Bedrock (`bedrock-runtime`).
- **Claude 4.7 and later models** return a 400 error for manual extended thinking, which leaves adaptive thinking as the route to interleaving.